Nobody on the hiking-route description team can recall why one bundle of speed tweaks vanished early in testing. The app writes trail summaries through the Claude API, and a newcomer is about to pay to test the same bundle again.

The report of a measured latency search, which weighs many changes on an eval, keeps this history in a section named "combinations by configurations". A combination is a set of changes switched on together. A configuration is one choice of model, effort and thinking. A pass runs a set of configurations over the same tasks, interleaved, with the current setup always included as the baseline. The section records three things: what the first pass dropped, the number on which each drop was decided, and what was left out. Reading it, the newcomer can tell a bundle rejected on a measurement from one that never ran.